**Q: If agents do so much of the work, how would I later find out who requested a change and who signed off on it? I'm reading Anthropic's AI-native SDLC playbook with audits in mind.**

The commit history answers that. In the playbook's software development lifecycle (SDLC), each stage ends by writing an artifact to version control, and the next stage begins by reading it. The artifacts include `intent.md`, `spec.md`, `plan.md`, the diff and its tests, the PR with its review findings, and the incident record. The playbook calls the committed artifact the thread running through the AI-native process. It says the chain of commits is also the audit trail, showing who asked for what, what the agent produced and who approved it.